After her push-to-talk key did nothing useful, Amara, a site reliability engineer, pressed it again and again. Claude Code then printed `Voice input is failing repeatedly and has been paused`.

Claude Code voice dictation shows this after three failures within 10 seconds. The pause lasts until 10 seconds have elapsed since the first of those failures. Before v2.1.202, only start-up failures counted toward it.

Waiting ends the pause but doesn't remove the cause. Usually the microphone or audio stack on the host can't capture audio. Typical cases are a headless server, a remote shell with no audio passthrough, or a denied microphone permission. Amara realizes her terminal tab is a remote shell on a build server. The steps are to confirm a working input device, fix the underlying problem, and only then trigger voice again.